**I'm a new Owner on our Team plan. A developer asked me to "refresh the plugin repo" in Claude, and I can't find the button. Where is it?**

The action is called **Re-sync**, and it's on the row for your marketplace, the Git repository that lists your organization's plugins. The steps apply to Team and Enterprise plans on claude.ai:

1. Go to **Organization settings > Plugins & skills > Marketplaces** (https://claude.ai/admin-settings/skills?tab=marketplaces). If **Policy** appears as its own page in your organization settings, open **Marketplaces** instead.
2. Find the marketplace's row and open its menu.
3. Select **Re-sync**. If the menu offers **Check for updates** instead, select that.

Members then get the plugin version that's on the repository's default branch.